`match block.type:` is a Python pattern for sorting the content blocks of a Claude Messages API response. When the request sets adaptive thinking with summarized display, `case "thinking":` handles blocks whose `block.thinking` holds the summary of Claude's reasoning, and `case "text":` handles blocks whose `block.text` holds the answer.

```python
client = anthropic.Anthropic()

response = client.messages.create(
    model="claude-opus-5-6",
    max_tokens=16000,
    thinking={"type": "adaptive", "display": "summarized"},
    messages=[{"role": "user", "content": "Is 391 a prime number?"}],
)

for block in response.content:
    match block.type:
        case "thinking":
            print(f"Thinking: {block.thinking}\n")
        case "text":
            print(f"Answer: {block.text}")
```